**Q: Skipped the strategy questions in claude-for-legal's /demand-intake. Is that logged anywhere?**

Yes, the intake file records it. The /demand-intake skill in the litigation-legal plugin writes two fields:

```yaml
strategic_block: skipped        # answered | partial | skipped
skipped_reason: string | null   # captured if user provided one
```

The `strategic_block` field takes one of three values, `answered`, `partial` or `skipped`, and a skip sets it to `skipped`. The `skipped_reason` field holds your reason if you gave one and is null otherwise. The strategic block is the set of questions on leverage, tone, privilege filters and related risks that the skill asks for material demands.